OffDeal's buyer sourcing skill is a set of instructions that encodes how experienced bankers find potential acquirers for a company being sold. With it, a long-running agent built on the Claude Agent SDK works autonomously for up to 4 hours. The agent researches buyers across 10 sourcing methods, cross-references what it finds and recursively refines its search. Anthropic's case study on OffDeal, an AI-native investment bank, says this depth and individual vetting would be difficult to sustain manually across hundreds of candidates.